Hard links are one reason a file upload fails in Claude Code's Chrome integration. When asked to attach a file to an upload field on a web page, Claude refuses any file that has multiple hard links. Such files are common inside package-manager stores like `node_modules`. The workaround is to copy the file and upload the copy instead of the original.